**Missing last lines in the job log**

A solar installer's back-office app writes one log row for each roof-survey analysis, filled in from live events. Rows for sessions that were archived mid-analysis never get an end state.

Each analysis is a workflow run in Claude Managed Agents (beta): a program the agent wrote, organized in phases and executed in the background. When an archive of the session succeeds, every open run ends with `{"type": "stopped"}`. The closing events, however, don't arrive on the stream. That applies to the run's `workflow_run.status_ended` and to the `workflow_run.phase_ended` of any phase that was still open. The app has to list the session's events after the archive to read them and complete its rows.

Deletion leaves less behind. After a delete that succeeds, no `workflow_run` event reports the end of the session's runs, so the app must close those rows without one.